**Comparison: design review, threat model and remediation plan tools in Pi Security for Claude**

Pi Security's listing in the Claude marketplace says that integrating the product with Claude enhances existing workflows and unlocks new ones, using what it calls an "industry-leading context engine." Three of the plugin's tool groups, ten tools in all, show how the names differ from one subject to the next.

The design review group is the largest of the three, with four tools:

```
pi_design_review_get
pi_design_review_markdown_create
pi_design_review_url_create
pi_design_reviews_list
```

Threat models have three:

```
pi_threat_model_app_get
pi_threat_model_app_section_get
pi_threat_model_apps_list
```

Remediation plans have three as well:

```
pi_remediation_plan_fetch
pi_package_remediation_plan_prepare
pi_package_remediation_plan_fetch
```

*Verbs.* Design review names use get, create and list. Threat model names use only get and list. Remediation plan names share none of those verbs and end in fetch or prepare.

*Variants.* Each group has one verb that appears twice, with a qualifier telling the two tools apart. The two design review create tools differ by "markdown" and "url." The two threat model get tools differ by the added word "section." The two remediation fetch tools differ by the added word "package."

*Common stems.* Every design review name begins with `pi_design_review`, and every threat model name begins with `pi_threat_model_app`. The remediation group has no single stem beyond the `pi_` prefix, because two of its names begin with `pi_package_remediation_plan` and one begins with `pi_remediation_plan`.

*Listing tools.* Design reviews and threat models each have one name ending in `_list`, while the remediation plan group has none.